**Q: Which query params are required on `GET /v1/organizations/api_keys`?**

None of them. Every query parameter on the Claude API's List API Keys endpoint (part of the beta organization API reference) is optional, so a bare request works. There are eight you can add:

- `after_id` and `before_id` are pagination cursors.
- `limit` sets the page size.
- `created_by_user_id` filters by the User who created the key.
- `key_types[]` filters by type of key.
- `principal_ids[]` filters by the user or service account that the key acts as.
- `status` filters by key status.
- `workspace_id` filters by Workspace.

Leaving them all off returns a page of up to 20 keys. That unfiltered call does not include admin API keys, which are listed only if you request them with `key_types[]`.